`EffortLevel::High` is the value that requests high effort in the Claude API's Rust SDK (crate `anthropic`, beta). It is passed to the `effort` setter of an `OutputConfig`, which is then attached to `MessageCreateParams` with `output_config`. The thinking config plays no part in setting it. Import `EffortLevel` and `OutputConfig` from `anthropic::types::messages`, and keep in mind that accepted effort settings vary from model to model.

```rust
use anthropic::types::messages::{EffortLevel, OutputConfig};

let params = params.output_config(OutputConfig::new().effort(EffortLevel::High));
```